**I'm new to this whole area and just came across neimo. in the Claude marketplace. What kinds of topics can I actually ask it about?**

The listing for neimo., k-ID's regulatory research assistant for children's digital safety, names five topics:

- age thresholds
- parental consent
- data protection
- advertising limits
- enforcement

neimo. answers questions on these subjects across 200+ markets. The Claude marketplace listing sums up the scope more briefly in its tagline, which refers to any kids' privacy or age-assurance question, answered with the law cited. All five topics sit within the plugin's focus on how children's digital safety is regulated.